**Porting a service from the Claude API to Amazon Bedrock. Do I keep `claude-fable-5-2` in my config or change it?**

Change it. On Amazon Bedrock (bedrock-runtime), Claude Fable 5.2 is identified as `global.anthropic.claude-fable-5-2`. Bedrock is the only one of the model's six platforms with a different string.

| Platform | Claude Fable 5.2 model ID |
| :---- | :---- |
| Amazon Bedrock (bedrock-runtime) | `global.anthropic.claude-fable-5-2` |
| Claude API | `claude-fable-5-2` |
| Claude Platform on AWS | `claude-fable-5-2` |
| Microsoft Foundry | `claude-fable-5-2` |
| Claude Models on Google Cloud (Google managed) | `claude-fable-5-2` |
| Claude Models on Google Cloud (Anthropic managed) | `claude-fable-5-2` |

Watch the two AWS entries. Claude Platform on AWS is listed separately from Amazon Bedrock and uses the short ID, so confirm which of the two you're targeting.